Claude Code's `"<plugin>" was not uninstalled:` message names a settings file and one of four causes:

* `it is still switched on in <file>, although the settings change reported no error`: the write reported success, yet the entry remains.
* `it is still switched on in <file>, and the settings change failed (<error>)`: saving failed for the reason in parentheses.
* `<file> is there and could not be read`: the file isn't readable as settings, for example invalid JSON.
* `<file> (not read: ...)`: the project or local settings file, or its `.claude` folder, links to a network location, or the path couldn't be examined.